**Inbox-manager rules on answer order and reply length**

The inbox-manager skill in Anthropic's Small Business plugin gives Claude two rules about the shape of an email reply drafted for a business owner. The first is to answer the customer's question first, because a reply that opens with pleasantries and reaches the answer in paragraph three is one the owner rewrites. The second is to match the length of the incoming email: "A one-line question gets a one-line answer." The skill's reasoning is that padding a short reply to look thorough wastes everyone's time and reads as a template.